**Q: My prompt says "click Submit" and Claude's computer use tool hits some other control. Coordinate math checks out. What now?**

Look at the instruction. When Claude picks a different element altogether, the typical causes are an ambiguous request or visually similar elements sitting near each other, and "click Submit" leaves room for both if the screen has more than one candidate.

Say where the element is and what it looks like, for example "the blue Submit button in the bottom-right". Then break the interaction into smaller steps instead of describing a long sequence in one instruction.

Scaling is the usual suspect for a different symptom, where clicks are consistently shifted in one direction.